**OpenID Connect Discovery 1.0 and PKCE verification in MCP**

OpenID Connect Discovery 1.0 supplies OpenID Provider Metadata, which does not define `code_challenge_methods_supported`, although OpenID providers commonly include that field. The Model Context Protocol (MCP) authorization specification, version 2026-07-28, depends on it to confirm support for PKCE, the mechanism that protects authorization codes. MCP clients MUST verify that the field is present in the provider metadata response and MUST refuse to proceed if it is absent. Authorization servers that provide OpenID Connect Discovery 1.0 MUST include it to ensure MCP compatibility.